**Q: We launched Claude Tag yesterday, and I expected it to see our issue tracker and repos automatically. It doesn't. Did setup fail?**

That's the expected starting state. Claude Tag (Team and Enterprise plans) launches with no access of its own to your organization's external systems. Granting access is a step that follows launch: connect the services you want Claude to work in, for example your issue tracker or data warehouse, and grant repositories to the Claude GitHub App. An Owner or a Claude Tag admin configures connectors for all of Slack, one workspace, or one channel. Members can also allow Claude to use their personal claude.ai connectors for their own requests.